Showing a caption in the Zoom plugin's React `LiveTranscription` sample, written for the Zoom Video SDK for Web, means keeping five pieces of data together. They are who spoke (`displayName: string`), the transcribed words (`text: string`), the time (`timestamp: number`), whether the result is final (`isFinal: boolean`), and whether it is a caption or a translation (`source: string`). The sample groups these in an interface called `TranscriptionEntry` and types its caption list with it.

```typescript
const [transcriptions, setTranscriptions] = useState<TranscriptionEntry[]>([]);
```